A 200 followed by a 404 on several runs in a row changes how the Compliance API's daily Security posture check treats an organization's open items. Regardless of the cause, resolve the organization's placeholders (stand-ins for what the stored activities or the response lacks) and its unresolved mismatches, with no review. Continue calling the Security posture endpoint for the organization, and if a 200 comes back, reopen what you resolved.